Fable cache pricing varies by release. Reading from the cache costs $0.20 per million tokens (MTok) on Claude Fable 5.2 and $0.25 per MTok on Claude Fable 5.1, and in both cases that is 0.025x the input price. Claude Fable 5 and Claude Mythos 5 charge $1 per MTok for cache reads. Writing to the cache on Claude Fable 5.2 depends on duration: $10 per MTok for 5-minute caching and $16 per MTok for 1-hour caching.